Aisha writes software for a hotel chain. When Claude asks her application which capabilities match a need, she replies with a hand-written sentence listing function names, and she wants a structured reply instead. The client-side tool search pattern in the Claude Cookbook recipe "Tool search with embeddings" (November 24, 2025) provides one. The application answers a `tool_search` call with a `tool_result` block whose `content` is a list of `tool_reference` content blocks, each naming one discovered tool rather than repeating its full definition. In Python:

```python
tool_references = [
    {"type": "tool_reference", "tool_name": "get_weather"},
    {"type": "tool_reference", "tool_name": "get_forecast"},
]
tool_results.append({
    "type": "tool_result",
    "tool_use_id": block.id,
    "content": tool_references,
})
```

Here `block` is Claude's `tool_use` block, so `block.id` ties the answer to the call. The recipe runs on `claude-sonnet-5-5` and sends the beta header `anthropic-beta: advanced-tool-use-2025-11-20`.